**Is there any tool call where reporting `INVALID_JSON` back to Claude is the wrong move?**

Yes: a strict tool call whose content block stays open. The usual pattern for fine-grained tool streaming (`eager_input_streaming`) on the Claude API is to wrap unparseable input as `{"INVALID_JSON": "..."}` and return it in a `tool_result` with `is_error` set to `true`. That pattern does not extend to the open strict call.

A strict tool's input can arrive in larger parts or all at once at the end of the call, even with fine-grained streaming on, and its block can stay open with the input cut short. Leave that call out of your next request altogether. Run the tool only when the stop reason is `tool_use`.